**Carta on the Claude marketplace**

Carta has a listing on the Claude marketplace at claude.com/marketplace/plugins/carta, where it appears as an integration with an "Add to Claude" link. The listing's one-line description of Carta reads "The connected ERP and legal platform for private capital." ERP stands for enterprise resource planning, a category of software that keeps an organization's operational and financial records together.

The integration is meant to bring two kinds of data directly into an AI workflow: cap table data and investor data. A cap table, short for capitalization table, is the record of who owns what share of a company. With this data available in Claude, a user can ask questions, run scenarios and uncover insights without context switching, which means without moving back and forth between separate applications. According to the listing, a user's Carta data "remains secure and integrated" during this work.

Nine tools are named on the Carta listing. A tool, in this setting, is a named operation that an integration makes available to Claude. In the order listed, they are:

1. `welcome`
2. `discover`
3. `fetch`
4. `list_contexts`
5. `set_context`
6. `list_accounts`
7. `get_current_user`
8. `cap_table_chart`
9. `cap_table_healthcheck`

Two of the nine names, `cap_table_chart` and `cap_table_healthcheck`, begin with `cap_table`. Another two, `list_contexts` and `set_context`, refer to contexts.